**`--max-budget-usd` and .gitignore discovery in Claude Code 2.0.28**

`--max-budget-usd` is a flag that was added to the SDK in Claude Code 2.0.28.

```
--max-budget-usd
```

The same version changed how Claude Code finds user-defined items. Discovery of custom slash commands, subagents and output styles stopped respecting .gitignore, so entries in that file no longer affect whether those three kinds of item are discovered.